An online furniture store runs a returns-handling agent on Claude Managed Agents. The agent was defined with Claude Opus 4.8 and `speed: "fast"`, the setting that requests fast mode. The developer wants to keep the model but knows that fast mode was removed for it on November 30, 2026.

Every agent with that combination needs an update. To remain on Claude Opus 4.8, the developer sends a `model` object without `speed`. That object must also repeat any settings that should be kept, so it's worth noting the current ones first.

The update produces a new agent version. Putting that version into use is a further step, and it takes the same changes that apply when a model is retired, described under "When a model is retired" in the documentation.